**"Group DMs aren't supported yet"**

Felix, a freelance-heavy design studio's art director, starts a Slack message with three collaborators and Claude. He mentions `@Claude` and gets this answer:

```text
Group DMs aren't supported yet. Try a channel or a 1:1 DM instead.
```

He is confused, because a coworker uses Claude in a similar conversation every day.

Claude Tag does work in group DMs, which are Slack direct messages among several people, when Claude has been added to them. This reply concerns the particular conversation: who is in the group DM, or how Slack shares it, keeps Claude from answering.

Felix should look at the membership of that group DM and how it is shared. The reply itself names two alternatives, a channel or a one-to-one DM with Claude, and he can take his request to either one.